**SEP-3415: subscribe-time authorization**

Subscribe-time authorization is the first permission check in SEP-3415, the Model Context Protocol (MCP) Events extension proposal created 2026-10-05. It applies when the caller is authenticated. In that case the server MUST verify that the principal, meaning the authenticated identity making the request, is permitted to subscribe to the requested event type with the arguments supplied. The check covers both the event type and its arguments. A Slack server, for example, confirms that the user has access to the channel specified in the subscription.